**Manual entry in the regulatory-legal plugin**

Manual entry is a line in the feed configuration template of regulatory-legal, a plugin in Anthropic's claude-for-legal repository. Unlike comment tracking, which the template offers as Enabled or Disabled, it is written as already switched on:

```markdown
**Manual entry:** Enabled — paste any regulatory development to trigger diff + gap tracking.
```

A user pastes in a regulatory development, and that triggers a diff against the user's policies along with tracking of any gaps found.